`BetaCloudConfigParams` sits in the middle of the three nested builders that describe a Claude Managed Agents (beta) environment in the Anthropic Java SDK. It is passed to `.config(...)` on `EnvironmentCreateParams`, which also has `.name(...)`. Its own `.networking(...)` method takes a `BetaLimitedNetworkParams`. All three classes are imported from `com.anthropic.models.beta.environments`.

```java
EnvironmentCreateParams.builder()
    .name("my-dev-env")
    .config(BetaCloudConfigParams.builder()
        .networking(BetaLimitedNetworkParams.builder()
            .allowPackageManagers(true)
            .allowMcpServers(true)
            .build())
        .build())
    .build()
```